**`prependPlugins`, `appendPlugins` and `pluginDigests`**

`prependPlugins` and `appendPlugins` are lists in Claude Code's managed settings that help decide which plugins belong to the organization. Claude Code 2.1.325 (November 13, 2026) changed plugins of a remote marketplace to count as the organization's when managed settings declare them, enable them and list them in either one. The same release deprecated `pluginDigests`, which is now ignored.